The platform group at a price-comparison site runs a gateway for agents' outbound traffic. A developer building a custom container for the site's research agent has begun hand-editing settings so that the agent's tools use it.

The release archive of self-hosted Claude Managed Agents already has a script for this job. `cma-with-egress` points a session's tools at the egress gateway, if the server runs one. To install it in a custom sandbox image, copy `image-build/with-egress.sh` to `/usr/local/bin/cma-with-egress` and make the file executable:

```dockerfile
COPY image-build/with-egress.sh /usr/local/bin/cma-with-egress
RUN chmod +x /usr/local/bin/cma-with-egress
```

The script runs before the worker starts, so it leads the start command: `cma-with-egress cma-with-repositories ant beta:worker run ...`. The second name there is the companion script that clones the session's repositories. If the image runs the archive's `kubernetes/sandbox/worker.sh`, that script adds both for you.